A description such as "Filters inbound CVs against job criteria" is not something Claude should quietly turn into an EU AI Act role and risk tier. The user is supposed to see the classification walk-through as it happens, and auto-classifying from a system description is ruled out. This instruction appears under the heading "Never classify silently" among the guardrails of `/ai-inventory`, the AI system inventory skill in the ai-governance-legal plugin of Anthropic's claude-for-legal repository.